The LSEG and S&P Global plugins are partner-built plugins included in Anthropic's financial services plugin repository for Claude. They bring those two companies' financial data and analytics directly into Claude. They appear in the same public GitHub repository as the financial analysis core plugin and the add-ons for areas such as investment banking, equity research, and private equity.